Limited availability is the status of three Claude models in the Microsoft Foundry lineup, and none of the three can be hosted on Azure, since Hosted on Anthropic is their sole option. They are Claude Mythos 5 (`claude-mythos-5`), Claude Mythos 5.1 (`claude-mythos-5-1`) and Claude Mythos 5.2 (`claude-mythos-5-2`). An invitation is what opens one further offering on Foundry, the research preview named Claude Mythos Preview.